**Cutting off a compromised app**

*An app of mine that uses App Attest with Claude for Foundation Models is compromised. Can I pause it and re-enable it later?*

You can stop it by revoking its integration, but that can't be undone. In the Claude Console, open the App integrations page at `platform.claude.com/keys/app-integrations` and find the integration. Open **More actions** (three dots) at the end of its row, choose **Revoke**, and confirm. Outstanding tokens are revoked, and devices lose the ability to request new ones. Every bundle ID in that integration is affected. To get access back through this beta Swift package, create a new app integration and update the app to pass the new client ID to `.appAttest(clientID:)`. Retired apps are stopped the same way.